**`client.Beta.Messages.Batches.ResultsStreaming`**

`client.Beta.Messages.Batches.ResultsStreaming` reads the results of a beta message batch in Anthropic's Go SDK. Given a context, the batch ID and a query of type `anthropic.BetaMessageBatchResultsParams`, it calls GET /v1/messages/batches/{message_batch_id}/results. The method returns exactly one value, `*jsonl.Stream[anthropic.BetaMessageBatchIndividualResponse]`. The other beta batch methods (`New`, `Get`, `List`, `Delete` and `Cancel`) return a value and an error, so this call is assigned differently.

```go
// query: anthropic.BetaMessageBatchResultsParams
stream := client.Beta.Messages.Batches.ResultsStreaming(ctx, messageBatchID, query)
```